**`anthropic-version` and `anthropic-beta` on Get Workspace**

`anthropic-version` and `anthropic-beta` are the two headers listed for Get Workspace, the beta Claude API endpoint at `GET /v1/organizations/workspaces/{workspace_id}` that retrieves one Workspace. Both are optional. `anthropic-version` takes a string, while `anthropic-beta` takes an array of `AnthropicBeta` values. In curl, the version header looks like this:

```bash
-H 'anthropic-version: 2026-10-21'
```